**One call, listed twice**

A call with event ID `E1` can appear in this order on a Claude Managed Agents (beta) stream:

```text
agent.custom_tool_use      E1, deploy
session.status_idle        requires_action, event_ids: [E1]
session.status_running
user.message               "While that runs, draft the release note."
agent.message              the draft
session.status_idle        requires_action, event_ids: [E1]
```

Starting the tool at both listings would deploy twice. With async tools on, which let the agent respond while a call is open, the client starts the call a single time from its own event and doesn't treat idle events as a to-do list.